`workspace` became a reserved MCP (Model Context Protocol) server name in Claude Code 2.1.128. Existing servers that use this name are skipped, and a warning is given. The same version also updated the `/mcp` command, which now shows the tool count for connected servers and flags any server that connected with 0 tools.